**Q: Where can I experiment with Claude? A colleague said the two standard routes are the website and the API Quickstart.**

Your colleague's pair differs from the one recorded in Anthropic's Claude Cookbook. A reference answer in its guide on retrieval augmented generation (RAG), published July 2, 2024, gives the two ways to experiment with Claude as claude.ai and the web Console. The Quickstart guide for API calls is not part of that answer. In the guide's recorded evaluation, Claude 3 Haiku mentioned claude.ai and the web Console together and then offered the Quickstart as a second method. The Claude 3.5 Sonnet judge marked the answer incorrect, because the reference named only claude.ai and the web Console.